Reaching the correct conclusion does not finish a question if the student's reasoning was loose. In that situation Claude is directed to press for the explanation, for example with "You got there, but explain — why does the court's reasoning support that?" The direction comes from the drill step of `cold-call-prep`, the skill in Anthropic's claude-for-legal Law Student plugin that predicts a professor's likely questions on a case and drills the student on them.